**Q: How should I branch on conflicts when publishing plugin versions? I'd like to know which are worth waiting out.**

Branch on `error_code`. A version upload in the Claude Enterprise Plugins API can produce two kinds of `409`.

When the `409` has no `error_code`, something else is still running on that plugin: another upload, or a change to which version members are served. Retry shortly.

When the code is `skill_name_taken`, the plugin is in the library marketplace and your version adds a skill with the same name as an organization skill. This one calls for a change. Either rename the skill in your plugin, or remove the organization skill in claude.ai.